**Q: Claude Tag, Google credential block on, service not fully refused. Which calls still fail?**

With **Block requests that mint new credentials** on for a Google Cloud identity in Claude Tag's federated agent access, these calls are among those refused on such services (current behavior, may change):

* Methods whose response carries a credential or signature, matched by method name, such as `generate`, `refresh`, `exchange`, `fetch`, or `acquire` methods ending in `Token`, `Key`, `Secret`, or `Password`.
* Signing methods such as `signJwt` and `signBlob`.
* `setIamPolicy` on any resource.
* Compute Engine `setMetadata`.

Reads such as `getIamPolicy`, `testIamPermissions`, and `tokeninfo` pass on those services. Bigtable's `generateConsistencyToken` also passes despite its name, because it returns no credential.